**Q: Why would a cash forecast need Ramp if the ledger is already connected?**

Because a ledger can lag behind card spending. The cash-flow-snapshot skill in Anthropic's small-business plugin uses Ramp for card spend that hasn't hit the books yet, which the skill calls the most common reason a forecast is quietly optimistic. Ramp has a second role as well. It holds real business and treasury account balances with history, so when the owner banks with Ramp, those balances give the forecast a sourced opening balance, in place of a number the owner had to remember.